Giving every Claude Code user the same MCP servers, with the ones they configure themselves not loading, requires writing a file to each machine, since server-managed settings can't carry it. Any process with administrator privileges can do this, including fleet management, GPO or MDM. The destination is the system path, `C:\Program Files\ClaudeCode\`, `/etc/claude-code/` or `/Library/Application Support/ClaudeCode/`, and the file that takes exclusive control is `managed-mcp.json`.